# Lab notebook: three changes tried against an advisor cache

Setup: a Messages API agent loop with thinking on, using the beta advisor tool (`advisor_20260301`) with `caching` enabled on the tool definition. The executor does the work, and the advisor reads the transcript and returns guidance. Each entry records a proposed change and what the platform's rules predict.

**Change 1: handle `encrypted_content` results differently from `text` results.**
Prediction: no effect on executor-side caching. The executor's prompt contains the advice in plaintext in both cases, so the two variants cache the same way.

**Change 2: disable `caching` during quiet stretches and re-enable it later.**
Prediction: harmful twice over. Toggling mid-conversation causes cache misses. It also counts as editing `tools`, and that edit can make the next request fail with a 400 error. Pick a value at the first request and keep it until the conversation ends.

**Change 3: remove the explicit `clear_thinking` setting of `keep: "all"`.**
Prediction: depends on the model. Claude Haiku 4.5 and earlier Haiku models, Sonnet models before Claude Sonnet 4.6, and Opus models before Claude Opus 4.5 fall back to `keep: {type: "thinking_turns", value: 1}`. A `keep` value other than `"all"` moves the advisor's quoted transcript on every turn, so advisor-side reads miss. Spend rises while advice quality stays the same. Claude Haiku 5.5, Claude Sonnet 4.6 and later Sonnet models, Claude Opus 4.5 and later Opus models, and Claude Fable and Claude Mythos models retain all turns by default and avoid those misses.

Decision: change 1 offers no caching benefit, change 2 is rejected, and `keep: "all"` stays for the Claude Haiku 4.5 configuration.